To fill a model picker in her survey-analysis tool, a Python developer used Boto3 to list the Claude models on Amazon Bedrock:

```python
import boto3

bedrock = boto3.client(service_name="bedrock")
response = bedrock.list_foundation_models(byProvider="anthropic")

for summary in response["modelSummaries"]:
    print(summary["modelId"])
```

Picking Claude Opus 5 then produced an HTTP 400 error:

```text
Invocation of model ID anthropic.claude-opus-5 with on-demand throughput isn’t supported. Retry your request with the ID or ARN of an inference profile that contains this model.
```

The script prints base model IDs, and in most AWS regions a base ID with no prefix fails this way. The request needs an inference profile ID, which puts a routing prefix and a period in front: `global.anthropic.claude-opus-5`. Exceptions exist, since a model's card among AWS's Anthropic model cards can show regions where the base ID works alone.